**How the model signals that it is idle during a running tool call**

Sometimes a tool call is still running and the model has no further work until its result arrives. The Claude beta Messages API gives the model a dedicated tool to call at that point, the wait tool. Its type is named `BetaWaitTool20261101`, and it is one member of `BetaToolUnion`, the set of tool types that can appear among a request's tools.